Priya, a backend developer, changed a setting in her coding agent's AWS deployment, and the update failed partway with little explanation. Her deployment comes from Anthropic's riv2025-long-horizon-coding-agent-demo repository, which was built for the AWS re:Invent 2025 demo and is now archived and unmaintained. Its infrastructure README handles a failed update of the AWS CDK stack in two moves. She first views the CloudFormation events for the stack `claude-code-dev` to see what happened, and she rolls the stack back only if that is needed.

```bash
# View stack events
aws cloudformation describe-stack-events \
  --stack-name claude-code-dev

# Rollback if needed
aws cloudformation rollback-stack \
  --stack-name claude-code-dev
```

Both commands go through the AWS CLI's `cloudformation` service, and both take the same `--stack-name` value.